**How do I look up one specific certificate on a tunnel through the Claude API?**

*I already have the IDs for my tunnel and for the certificate. I just want to pull that one record.*

Use the Get Tunnel Certificate endpoint of the Claude API's Tunnels API. It fetches a single tunnel certificate by its ID, and both IDs go in the URL path:

```
GET /v1/tunnels/{tunnel_id}/certificates/{certificate_id}
```

The certificate sits under its tunnel in the path, which is why you supply the tunnel ID as well as the certificate ID. Keep in mind that the Tunnels API is in research preview: every request needs the `anthropic-beta: mcp-tunnels-2026-06-22` header, and the API may change without a deprecation period.